**What is kept after a schema-constrained Claude request**

Up to 24 hours since last use: that is how long the JSON schema stays cached after a Claude structured outputs request with a plain JSON schema. Neither the prompt nor the model's output is stored. Tools marked `strict: true` (strict tool use) share the grammar pipeline, so this handling covers them too. Claude Platform labels the feature's zero data retention (ZDR) eligibility as qualified, with restrictions applying to Covered Models.